The Word detailed analysis in Claude Academy's campaign analysis example ran 10-15 pages, and Claude produced it alongside an Excel dashboard. It contained an Executive Summary, a part titled "What Is Working: Top Performers & Success Patterns," and a part titled "What Is Not Working: Underperformers & Root Causes." It also included strategic recommendations, presented as a Q4 action plan.